**Signs that an MCP server should add authorization**

Per-user rate limits, per-user usage tracking and an audit trail of who did what all point the same way. So do a server that touches a user's emails, documents or databases, APIs that need the user's consent, and enterprise deployments with strict access controls. In each of these situations the Model Context Protocol (MCP, version 2026-07-28) strongly recommends authorization based on OAuth 2.1, although the protocol doesn't require any server to implement it.